**What comes back after updating a Managed Agents vault?**

*After I rename a vault through the Claude API, do I just get an empty success response, or can I read the new values from it?*

You get the vault back. The Update a Vault endpoint (`POST /v1/vaults/{vault_id}`) in the Claude API's Managed Agents beta returns a `BetaManagedAgentsVault` object, which represents a vault that stores credentials for agents during sessions. An example 200 response contains the identifier, the name, the metadata, a `type` of `"vault"`, the creation and update timestamps, and `archived_at`, which is null in this example:

```json
{
  "id": "vlt_011CZkZDLs7fYzm1hXNPeRjv",
  "archived_at": null,
  "created_at": "2026-03-15T10:00:00Z",
  "display_name": "Example vault",
  "metadata": {
    "environment": "production"
  },
  "type": "vault",
  "updated_at": "2026-03-15T10:00:00Z"
}
```